To let a gateway at `https://mcp-gateway.example.com` receive agent identity tokens from a self-hosted Claude Managed Agents server, make two edits to the settings file. One lists the gateway's hostname in `mcp.allowed_hostnames`. The other identifies the gateway by an `https://` URL in `audience` and gives, in `urls`, the prefixes of MCP server URLs eligible for its tokens. Both fields sit under `direct.audiences`, beside `issuer` and `key_file`, in `agent_identity`:

```yaml
agent_identity:
  issuer: https://agents.example.com
  key_file: /run/cma-server/agent-identity/signing-key.pem
  direct:
    audiences:
      - audience: https://mcp-gateway.example.com
        urls:
          - https://mcp-gateway.example.com
```